**Python: is upgrading `anthropic` enough to get OpenTelemetry spans?**

*I thought one pip command would cover it, but my script has never touched OpenTelemetry.*

In your case it takes two commands. First, bring the Anthropic Python SDK to its latest version:

```bash
pip install --upgrade anthropic
```

Then, because your script doesn't use the OpenTelemetry SDK yet, install that as well:

```bash
pip install opentelemetry-sdk
```

The second command gives you the OpenTelemetry SDK with a console exporter for printing spans. It's conditional: an application that already uses the OpenTelemetry SDK needs only the first command. After installing, register a tracer provider, the OpenTelemetry object that creates spans and passes them to your exporter, before the first Claude call that you want to trace.